**I commit `.terraform.lock.hcl` in my Anthropic Terraform provider repo, so I assumed the `.tfstate` file goes in Git too. And is it fine to leave plan files as ordinary CI artifacts?**

No on both counts. The lock file belongs in version control, because it records the provider release that every machine should use. State is different: when you use the Anthropic Terraform provider, never commit `.tfstate` files.

Handle saved plans as secrets as well. A saved plan records the value of every variable that isn't declared ephemeral, so it can hold sensitive input. The same rule covers your pipeline: any state or plan artifact in CI should be treated as a secret.